Every quarter, the infrastructure team for a podcast transcript summarizer refreshes the secret material behind its encryption keys. One of those keys protects data in a Claude Platform workspace, and a developer has drafted a ticket to update Claude after each refresh and switch off the old versions.

Both steps can be dropped. With customer-managed encryption keys (CMEK), the key lives in your key management service (KMS), and Claude holds a record pointing to it. Rotating the key material within the same key happens in your KMS, on a schedule you choose, and needs no action in Claude. Earlier key versions should stay enabled after the rotation.

This applies to new material within the same key. Swapping in a different key is another matter: a workspace can't switch keys once one is attached.